The comment `# Real output is untrusted: escape its angle brackets.` sits inside `run_tests`, the slow tool that Anthropic's Python async tool loop example for the Claude Messages API runs in the background. The example itself returns a fixed string, so the comment is a warning for developers who connect a real test suite. That suite's report is untrusted, and its angle brackets should be escaped.

```python
def run_tests(package: str) -> str:
    if stop.wait(timeout=10):
        raise RuntimeError("The test run was stopped.")
    # Real output is untrusted: escape its angle brackets.
    return f"{package}: 227 passed, 1 failed (test_login)"
```

Here `stop` is a `threading.Event`.